**Admin note: organization controls in unified Claude on Team and Enterprise plans**

Team and Enterprise members get the unified Claude experience, where chat and Claude Cowork share one conversation, when **Chat and Cowork unified** is turned on. Several organization-level controls then affect what members can do.

**Auto permission mode (Team and Enterprise).** Permission mode decides when Claude asks before it acts. An admin can turn off Auto, the mode in which Claude doesn't stop to ask about each step. With Auto off, members can't choose it. Admin settings call it **Automatically approve**.

**What Manual covers.** In Manual mode, Claude asks before using new tools or opening new sites. Connector tools that a member has set to **Always allow** can still run with no prompt. Manual is the Enterprise default, with one exception: the Cowork side panel in Chrome.

**Always ask (some accounts).** On a connector's **Permissions** tab, a tool can be set to **Always ask**, and Claude is then built to ask before each use of that tool. The option isn't on every account, and it has exceptions. On Team and Enterprise plans, the organization's settings come first.

**Web search (Team and Enterprise).** Members have no toggle to turn on, because Claude searches the web when that helps. An Owner can turn web search off for the organization.

**The Cowork setting (Enterprise).** Tasks that ran on a member's computer need **Cowork** on at two levels, the member's role and the organization. Turning it off at either level makes those tasks open read-only. When a member reports that such a task is read-only, check both levels.